A caterer wants help drafting a menu proposal and cannot tell whether his request has enough detail. Anthropic's article "Best practices for prompt engineering for 2026" offers a test, on the view that more specific instructions give better results. A sufficiently specific prompt includes clear constraints (word count, format, timeline), relevant context (the audience and the goal), the desired output structure (table, list, paragraph), and any requirements or restrictions (dietary needs, budget limits, technical constraints).

The article illustrates this by replacing "Create a meal plan for a Mediterranean diet" with "Design a Mediterranean diet meal plan for pre-diabetic management. 1,800 calories daily, emphasis on low glycemic foods. List breakfast, lunch, dinner, and one snack with complete nutritional breakdowns." The caterer can check his own draft against the four items and add the length, the client and occasion, the layout, and the budget.